**What the Archil EDGAR sandboxes do and do not protect**

The host is protected in the Archil EDGAR demo from anthropics/claude-quickstarts, but sessions are not protected from one another. An agent has bash in its sandbox and can read both secrets delivered there: the mount token that `archil mount` needs, and the environment key that `ant beta:worker run` uses and that also claims work. Given this exposure, the README's advice is to scope the token to a disk with nothing else on it. Of the demo's three credentials, the only one kept on the host and out of the sandboxes is the Archil API key.